**Mocked external dependencies in the Browser Use Demo tests**

`BrowserTool`, `asyncio` event loops and environment variables are the three external dependencies that the Browser Use Demo tests, in Anthropic's claude-quickstarts repository, replace with mocks (stand-ins used during testing). `BrowserTool` is mocked to avoid Playwright dependencies, Playwright being the library that the demo uses for browser automation. The `asyncio` event loops are mocked for controlled testing, and environment variables are mocked via `monkeypatch`.